Up to 10x faster Playwright test runs is the claim made in the Claude plugin marketplace listing for Endform. The approach it describes is parallel execution, meaning that tests run at the same time, and it applies to the Playwright suite a team has already written. A second purpose sits alongside the speedup: keeping a suite in good health while it gets larger. Both jobs, running the existing tests in parallel and maintaining a growing suite, are what the listing attributes to Endform.